**Q: If someone reads only one finding from a `/synthesize-research` report, it's supposed to make sense alone, correct?**

A: Correct. The output format of the `synthesize-research` skill, in Anthropic's product-management plugin, says that each finding should stand on its own. The standard it sets is that a reader should be able to read any single finding and understand it without reading the rest. The same output format calls for clear headers and structured formatting. So a synthesis that follows the skill is organized under headers, and none of its findings should depend on the reader having gone through the others first.